**If I cap one Claude API workspace, is that capacity locked away from everyone else?**

*Our organization has 2,000,000 input tokens per minute for a model. I want to limit one workspace to 1,500,000, but I worry the others are then stuck at 500,000 forever.*

They aren't. A workspace rate limit is a ceiling on that workspace, and any portion it leaves unused stays available to your other workspaces. With your numbers:

| Capped workspace consumes | Others can use |
| --- | --- |
| 1,500,000 (at its limit) | 500,000 |
| 1,000,000 | 1,000,000 |
| 0 | 2,000,000 |

The others have 500,000 only while the capped workspace uses its full limit. When it sits idle, they can draw on all 2,000,000 input tokens per minute. Per-workspace rate limits can't be configured on Claude Platform on AWS.